**How assistant text reaches a Managed Agents event stream**

A Claude Managed Agents session reports its activity as events, which a client can read in real time over Server-Sent Events. By default, the agent's text arrives as buffered `agent.message` events. "Buffered" means that the event is emitted only once the model request that produced it has finished, so a long reply appears all at once after a wait.

Live previews close that gap. A client that opts in receives fragments of the text while the model is still generating and can display them as they come. The fragments are a display aid. The buffered `agent.message` remains the authoritative record in every case, and a client that pays no attention to previews still gets a stream that is complete and correct.

Two event types carry a preview: `event_start` announces an upcoming event, and `event_delta` delivers a piece of its text. Their names stand out, since every other Managed Agents event type follows a `{domain}.{action}` pattern, as in `agent.message` or `session.status_running`. These two are the single exception to that convention. They are also stream-only: listing a session's events with `GET /v1/sessions/{id}/events` never returns them.

Developers who have streamed from the Messages API should expect a different wire format. A Managed Agents preview labels its delta `content_delta`, where Messages API streaming uses `content_block_delta`. An accumulator written for the Messages API therefore needs changes before it can assemble a Managed Agents preview.